**How do I know my Azure workload's token exchange with the Claude API actually worked?**

Look at the response from `POST /v1/oauth/token`, the Claude API endpoint where Workload Identity Federation swaps a token issued by Microsoft Entra ID for a short-lived Anthropic access token. Success is an HTTP `200` whose body contains two things to check: an `access_token` that begins with `sk-ant-oat01-`, and an `expires_in` value giving that token's lifetime in seconds. Run the test from the Azure resource itself, because the Entra token comes from that resource's managed identity. Your workload then calls Claude with the returned `sk-ant-oat01-` token. The Entra token serves only as the input to the exchange.